**I need Claude Opus 5.6 to return a list of novel titles into a Java object, with the SDK's schema pre-check off. How do I build the params?**

Use structured outputs in the Claude Java SDK: define a class for the response and pass it to `outputConfig`.

```java
import com.anthropic.core.JsonSchemaLocalValidation;
// ...

static class BookList {
    public List<String> books;
}

void main() {
    StructuredMessageCreateParams<BookList> createParams = MessageCreateParams.builder()
        .model(Model.CLAUDE_OPUS_5_6)
        .maxTokens(2048)
        .outputConfig(BookList.class, JsonSchemaLocalValidation.NO)
        .addUserMessage("List some famous late twentieth century novels.")
        .build();
}
```

The JSON schema is derived from `BookList`, and the built object is typed `StructuredMessageCreateParams<BookList>`. The pre-check you mention is called local schema validation, and the second argument, `JsonSchemaLocalValidation.NO`, switches it off. That option is there for compatibility issues, such as an outdated SDK rejecting a schema the API accepts. The API validates the schema regardless.